A Slack channel that nobody has customized still has rules for Claude. They come from the channel's workspace and from the Slack defaults that an organization owner chooses in claude.ai. If those rules are the ones the channel should obey, the correct action is to not touch the setting at all. This is how inheritance of Claude Tag settings works, and it matters when using the Claude Tag API, a beta restricted to Claude Enterprise organizations.